A team that keeps its work items and delivery data in an OpenText delivery product, and wants an AI assistant to search those records, create new ones, or update existing ones, can find a plugin for that purpose on the Claude marketplace. The plugin is named OpenText SDP. According to its marketplace entry, it links AI assistants to OpenText delivery products and lets them carry out those three operations securely.